**Q: I know Claude for Legal defends its Excel outputs against formula injection. Is the escaping rule for HTML dashboards basically the same idea?**

Yes, and the dashboard template in Anthropic's claude-for-legal repository draws that comparison itself. It describes escaping untrusted input as "the HTML-surface equivalent of the formula-injection defense on the Excel side." The threat is the same in both cases: attacker-controlled cell content. What differs is the execution surface, which is browser JS for an HTML dashboard instead of a spreadsheet formula. The template states the consequence this way: "A dashboard the reviewer opens in a browser is a trust boundary; treat it like one."